Being HIPAA eligible does not make every part of a Claude API request a safe place for protected health information (PHI). Tool schemas are the exception, and the reason is storage: once compiled, they go into a cache apart from message content, without the PHI protections given to prompts and responses. For that reason PHI is banned from the schemas of tools that use strict tool use, enabled with `strict: true`.